# Timeline: one attestation on `oauth_conditional_access`

This timeline tracks a single control on the Security posture page in claude.ai, which compares Claude settings with Anthropic's recommended security controls.

**Before anyone acts.** `oauth_conditional_access` is a manual control. Anthropic cannot read such a setting, which may sit in another vendor's console, so its result comes from a person. Nobody has recorded a statement yet, and the result is `not_attested`.

**March 1: an administrator attests.** An attestation is a recorded statement of how the organization stands on the control. The choices are `completed` (in place), `accepted_risk` (not in place, with the risk accepted), and `control_failed` (not in place). Having confirmed the setting, an administrator who can attest picks `completed`.

**Same session: a question.** The page can ask a question at this point, and in some cases the answer is mandatory. Whatever the administrator writes is kept as the attestation's comment, with a ceiling of 2,000 characters.

**On save.** Security posture sets an end date 90 days after the save, which here is May 30. Had the administrator chosen to save without an end date, the attestation would have none.

**March 2: a tool reads the Compliance API.** The control is now `passed`, since a Completed attestation is in effect. The comment is out of reach: the current-results endpoint returns no comments, and the Activity Feed activity for the attestation neither contains the text nor reveals that it exists.

**May 30: the end date arrives.** Assuming nobody changed or cleared the attestation earlier, it stops being in effect, and the manual control returns to `not_attested`.